With the standalone Claude Science app closed, members have no Claude Science while their organization lacks access or their admin hasn't enabled it. Their earlier work isn't moved, though they can't open it through the app. An organization still waiting is emailed when it can turn on Claude Science (beta) in Claude, and its members might be able to add app work sooner, provided **Allow members to add previous Claude Science app work** is on. Admins can check where their organization stands at **Organization settings > Claude Science**.